The Bulk Photo & Video Upload for Etsy plugin, listed in the Claude marketplace, includes a connector named Makebox. Its listing states that Makebox connects to mcp.makebox.ai. The connector ships alongside the plugin's five skills, which handle tasks such as uploading photos, adding videos and writing alt text for Etsy listings.